A Slack user without a Claude seat can still tag `@Claude` in a channel, as long as their workspace is paired with a Claude organization and an Owner hasn't restricted access. Owners have two ways to restrict it: allow only people in the Claude organization or, on Enterprise only, allow specific roles. Open access for the whole paired workspace is the default for channels in Claude Tag, Anthropic's Slack product for Team and Enterprise plans.